**Q: My onboarding job might run twice for the same person. I figured that posting the same email again to the Claude API would just resend the invite. Right?**

It fails instead. When a pending invite already exists for the email address, `POST /v1/organizations/invites` returns HTTP 400 with the code `invite_already_exists`, and the error message names the existing invite.

A different code applies if the person has already joined. When the email address belongs to a user in the organization, the request fails with HTTP 400 and `already_member`, and the message names that user.

Both codes appear as the value of `error.details.error_code` in the response body, so your job can tell someone with an outstanding invite apart from someone who is already a member.